**Jonathan Echavarria on Claude Platform on AWS**

Jonathan Echavarria, a Principal Research Scientist quoted on Anthropic's "Claude on AWS" page, credited Claude Platform on AWS with three things. He said it helped simplify how his organization accessed Claude and improved the experience for key users such as its Claude Code engineers. He also said it gave a practical path to integrate further frontier AI capabilities into cybersecurity and engineering workflows, "while staying within our existing cloud operating model."